**Q: A colleague submitted a plugin to our Claude org library and proposed giving it to everybody. I'd like only some teams to have it. Do I need to send it back?**

You can change that yourself while reviewing. Open the request on the "Requests" tab of Organization settings > Plugins & skills, which Team and Enterprise organizations use for skill and plugin submissions. Choose how the item is offered and who gets it: everyone or specific groups. Your colleague's proposed offering is preselected, but you're free to change it.

Then click "Approve" to publish the plugin. If the plugin itself needs work, click "Request changes" instead and add a note for the person who submitted it.